**A shortened history with no specific diagnosis**

Sometimes an application removes or replaces earlier messages and the Claude API cannot match the change to a precise pattern like `rolling_truncation` or `compaction_summary`. The same thing happens when one request contains multiple edits. Replayed `thinking` blocks still fail the preserved thinking prefix check, and the remedy does not differ from ordinary truncation or compaction fixes, so inspect sliding-window and summarizing code first. The diagnosis in this case shows kind `blocks_removed` or `blocks_replaced` with the pattern `unknown`.